**Briefing: reviewing a close after it ends**

*Subject:* retrospective, metrics and follow-up in the close-management skill of the finance plugin in Anthropic's knowledge-work-plugins repository.

*Caveat:* The skill does not provide financial advice, and qualified financial professionals should review all close activities.

**The retrospective.** After each month-end close, the skill has the team ask five questions:

1. What went well this close that we should continue?
2. What took longer than expected and why?
3. What blockers did we encounter and how can we prevent them?
4. Were there any surprises in the financial results we should have caught earlier?
5. What can we automate or streamline for next month?

**The metrics.** Five measures are tracked over time. Soft close is the point at which journal entries are finalized, and hard close is the point at which the financial statements are finalized.

| Metric | Definition | Target |
|---|---|---|
| Close duration | Business days from period end to hard close | Reduce over time |
| # of adjusting entries after soft close | Entries posted during management review | Minimize |
| # of late tasks | Tasks completed after their deadline | Zero |
| # of reconciliation exceptions | Reconciling items requiring investigation | Reduce over time |
| # of restatements / corrections | Errors found after close | Zero |

**Related fixes.** The second metric bears on a bottleneck that the skill calls management review changes, in which large adjustments turn up during review. Its solution is a better preliminary review process and a team empowered to catch issues earlier. A separate bottleneck, missing supporting documents, traces to scrambling for documentation at close and is solved by keeping documentation up throughout the month.